Priya runs her company's Claude Code cloud sessions on in-house Linux machines. She wants her own script to be what starts for every session, and her current idea is to swap out the installed binary on each host by hand.

The self-hosted runner has a flag for this. The runner is the process that executes Claude Code cloud sessions on your hosts in a self-hosted environment, which is in public beta on Team and Enterprise plans. `--exec-path <path>` names the binary or wrapper script that the runner spawns for each session. Left unset, the runner spawns its own binary.

```bash
claude self-hosted-runner \
  --environment-secret-file /etc/runner/secret \
  --exec-path /opt/runner/session-wrapper.sh
```

In a container definition, Priya can set `SELF_HOSTED_RUNNER_EXEC_PATH` to the same path instead. If both are present, the flag wins.